The founder of a small fintech company is choosing a model and can't decide what to test first. His customers never read raw chat answers; they receive slides and spreadsheets. He wants to know what settled the choice for a company serving similar users.

Rogo, an AI platform built for finance, faced that choice. Strib Walker, its Head of Product, told Anthropic that artifact creation, meaning the production of deliverables such as decks and financial models, was the factor that most directly tipped Rogo's decision to use Claude. Rogo's most recent benchmarks at the time focused specifically on artifact generation in PowerPoint and Excel, because those are the primary formats of real-world financial analysis and reporting. Walker said Claude showed strong improvements in PowerPoint generation. The versions he named as integrated across Rogo's platform were Claude Opus 4.7 and Claude Sonnet 4.6.